Supersurf is a plugin listed in the Claude marketplace. Its listing describes it as "Where and when to surf: forecasts, tides, spots and surf schools," so it covers both the choice of a place to surf and the timing of a session. The developer named as its maker is "system operator". In the marketplace, Supersurf appears under two categories, Travel and Trips, and its page carries an "Add to Claude" button.